**Q: Apollo GraphOS Tools has just two tools, one to search the docs and one to read them. Correct?**

It has three. The Apollo GraphOS Tools MCP server, listed in the Claude marketplace as GraphOS MCP Tools, does include the two you named: ApolloDocsSearch (described as Docs Search) for querying across Apollo's documentation, and ApolloDocsRead (Docs Read) for retrieving the full Markdown of a documentation page. The third is ApolloConnectorsSpec (Connectors Spec), which supplies the official Apollo Connectors specification used when creating or modifying REST-to-GraphQL integrations. The complete tool list is:

- `ApolloDocsSearch`
- `ApolloDocsRead`
- `ApolloConnectorsSpec`